**`desktop` policy keys and `telemetry.resource_attributes` in the Claude apps gateway**

`desktop` policy blocks in the Claude apps gateway gained support for newer Claude Desktop keys in Claude Code 2.1.281 (September 23, 2026). Those keys include `blockReadsOutsideWorkingDirectories` and `disableBypassPermissionsMode`. The same release added `telemetry.resource_attributes` to the gateway config. That setting puts fixed labels on the telemetry of Claude Desktop sessions and of `/login` sessions.